Devon inherited a half-finished Rust export tool from a colleague who left. It saves the top-level record of each configuration, yet Devon suspects that related pieces are fetched somewhere else and wants a checklist of what to add.

The records are Claude Tag bundles, a beta organization resource in the Anthropic Rust SDK. A bundle has five sub-resources, each reached by chaining one more accessor onto `client.beta().organization().claude_tag().bundles()`: `plugins()`, `repositories()`, `credentials()`, `domains()` and `targets()`. Each one maps to a path under `/v1/organizations/claude_tag/bundles/{bundle_id}/`, for example `/v1/organizations/claude_tag/bundles/{bundle_id}/domains`.

To read them, Devon calls `retrieve` on `plugins()` and `repositories()`, and `list` on the other three.

```rust
// params is a TargetListParams
let targets = client
    .beta()
    .organization()
    .claude_tag()
    .bundles()
    .targets()
    .list(params)
    .await;
```